A cost estimate that reuses token counts from an earlier Sonnet model will come out too low for the Sonnet model released on June 30, 2026. Its new tokenizer produced approximately 30% more tokens from identical text, with the precise amount varying by content and workload shape. The per-token rate was $2 / $10 USD per million tokens (MTok), introductory until August 10, 2026, when it became standard. The model with this price and tokenizer was Claude Sonnet 5.